Claude's directory of connectors held over 300 third-party connectors as of June 8, 2026, according to Anthropic. The company also said that these connectors were used by millions of people every day. Connectors are built on the Model Context Protocol (MCP), and Anthropic gave the figures while announcing that developers could submit MCP servers to the directory directly in Claude.